A recipe assistant that should answer in a few lines, yet returns several paragraphs, needs its length expectation written into the prompt when it runs on Claude Opus 5. A direct line such as "Keep your answers concise" asks for the behavior you want. Turning down the effort setting is the wrong tool for this job, because reduced effort cannot be counted on to make this model's replies shorter, and long replies can be its default.